Claude Desktop on 3P, meaning Claude Desktop with inference routed through a third-party provider, has these prerequisites for people and tooling when an organization moves to it from Claude Enterprise:

- An Owner or Primary Owner of the Claude Enterprise organization. An organization export can be run only by the Primary Owner.
- An admin for the cloud account, project, or subscription that will run inference.
- A way to deliver settings to devices, which can be the Enterprise Admin Console, an MDM profile, or a bootstrap server.